# Marketing Review in Anthropic's Legal Team

Anthropic's guide "How Anthropic's Legal team uses Claude" describes four Claude-powered workflows that the company's own lawyers have built into daily practice: marketing review, outside business activity review, privacy impact assessments, and contract redlining. All four target work that follows a standard shape, and a lawyer reviews the output before anything moves downstream. Marketing review shows the pattern in two stages.

The first stage belongs to the marketer. With the Marketing Material Self-Review Tool, Anthropic's go-to-market employees check their own content before sending it to Legal for final review. A marketer pastes a draft into a Claude Project, and Claude analyzes it using a skill that captures the legal team's historical guidance and review framework. The tool flags issues such as publicity rights concerns, overstated claims, and statistical accuracy problems. Each flag is labeled low, medium, or high risk, and the tool suggests fixes before the marketer submits a formal review ticket.

The second stage belongs to a lawyer. Content that is submitted for formal review gets triaged to the right lawyer, and the pre-flagged issues travel with it.

Anthropic reports that turnaround time dropped from two to three days down to 24 hours after the tool went live. The company's lawyers still read every blog post. The self-review layer just clears the obvious issues, so review time can go to the calls that require judgment.